Supporting all the language variations, framework integrations and toolchain connections would have taken a prohibitive amount of work three years earlier, in the view of a CircleCI Principal Engineer. He credited Claude with getting the company's agent to market sooner: "Claude allowed us to bring Chunk to market faster than we would have otherwise." The engineer, who also stated that CircleCI could not have built Chunk without the Claude Agent SDK, was Michael Webster.